Moving a CI security scan from a Claude API key to Amazon Bedrock takes three edits to the GitHub workflow. Add `id-token: write` under `permissions`, insert an `aws-actions/configure-aws-credentials@v4` step after checkout, and replace the `anthropic_api_key` input with the Bedrock switch below while leaving every other input in place.

```yaml
      - uses: anthropics/claude-plugins-official/plugins/claude-security
        with:
          use_bedrock: "true"
          # ...
```

Bedrock is one of several alternative authentication methods, each needing only a few changed lines, that the Claude Security Plugin's GitHub Action supports.